What your shell exports reaches the stack when you upgrade self-hosted Claude Managed Agents on Docker Compose. Three variables would be passed to the server and used for model calls, so clear them with `unset ANTHROPIC_BASE_URL ANTHROPIC_API_KEY ANTHROPIC_AUTH_TOKEN`. A custom project name belongs in an exported `COMPOSE_PROJECT_NAME`. A stack with extra Compose files needs all of them listed, `docker-compose.yml` and any `docker-compose.override.yml` included, in `COMPOSE_FILE`. For example:

```bash
export COMPOSE_FILE=docker-compose.yml:docker-compose.egress.yml
```